Zipping a plugin straight into the outputs folder carries two risks: permissions may make the write fail, and temporary files may be left there. The way around both is to build the `.plugin` archive under `/tmp/` and copy the finished file over afterward:

```bash
cd /path/to/plugin && zip -r /tmp/plugin-name.plugin . -x "setup/*" && cp /tmp/plugin-name.plugin /path/to/outputs/plugin-name.plugin
```

Claude is told to do this every time by the cowork-plugin-customizer skill in Anthropic's knowledge-work-plugins repository.